Security and legal departments that review people's chats and Cowork sessions can include what those people hand to Claude in Slack in that same review. Anthropic says this is possible because transcripts of Claude Tag sessions started in Slack are now retrievable. The route to them is the Compliance API, where the feature was announced on November 3, 2026, in beta for Claude Enterprise organizations.